Checking from Python which rate limits a Claude workspace overrides takes the workspace's ID and an Admin API key in `ANTHROPIC_API_KEY`. The ID goes in as the first argument with no keyword, and the loop needs no paging logic because the SDK requests additional pages during iteration. The Rate Limits API method for this job is `client.organization.workspaces.rate_limits.list`.

```python
client = anthropic.Anthropic()

workspace_id = "wrkspc_01JwQvzr7rXLA5AGx3HKfFUJ"
for entry in client.organization.workspaces.rate_limits.list(workspace_id):
    print(entry.group.type, entry.models)
```